**I got a `deployment_run.*` webhook from Claude Managed Agents and want the full record for that run. Do I have to list all the runs and search through them?**

There's a direct lookup. A deployment run (ID prefix `drun_`) is the record of one trigger attempt of a deployment, and the webhook event carries its ID in `data.deployment_run_id`. Pass that value to the Python SDK's retrieve method:

```python
# run_id is the webhook event's data.deployment_run_id
run = client.beta.deployment_runs.retrieve(run_id)
print(run.created_at, run.session_id or run.error.type)
```

The raw HTTP form is `GET /v1/deployment_runs/{deployment_run_id}`, which needs the `managed-agents-2026-04-01` beta header. The SDK sets that header for you on `client.beta.deployment_runs.*` calls. The result has a `session_id` when the run succeeded and an `error` when session creation was rejected.